Proof of ownership rests on one fact: only someone who administers a cloud account can run the short setup that Anthropic's Verification Portal checks. An organization first tells the portal which account it means, then lets Anthropic read what verification requires, and finally has the portal confirm the outcome. Those stages of identifying the account, granting verification access and verifying make up the process of linking a cloud account. If the account already has zero data retention (ZDR) or a data retention exemption, or the organization offers end customers ZDR, it should contact its Anthropic account team before starting.